A developer at a board-game rules assistant wants a card showing "list price" beside "our price" for last month's Claude usage. A row from the cost endpoint contains:

```json
{"amount": "91250", "list_amount": "100000"}
```

Both fields of `GET /v1/organizations/analytics/cost`, in Claude Platform's beta Usage and Cost Analytics API, are decimal strings in cents. `list_amount` is the list price, here $1,000.00. `amount` is the cost after discounts, here $912.50. Displaying either value directly as dollars overstates it a hundredfold, so the code parses the string as a decimal and divides by 100.

The label on the second figure needs care. `amount` is calculated before credits, so any credits the organization holds haven't been subtracted. A label like "cost after discounts, before credits" is accurate, and billed amounts should come from the invoice.